With a credential restricted to its own organization, and only with one, a linked Claude Console organization under Enterprise Frontier Safeguards can still reach a short list of Compliance API paths while the parent's Compliance API is off. `GET /v1/compliance/review/items/{item_id}` serves flagged messages. Paths under `/v1/compliance/review/cases` and `/v1/compliance/review/notices` serve Safety Cases and Safety Notices. Those under `/v1/compliance/transparency_log/` serve the Transparency log. `GET /v1/compliance/activities` is the Activity Feed, including Access Transparency events. Every other endpoint returns an error.